**Can I just throw away everything rated `descriptive` in the Compliance API's Security posture results? It sounds purely informational.**

Leave those entries out of the counts, but look at them first. The `descriptive` rating also covers `status` `not_evaluated`, which means that the setting, or another setting that decides whether the control applies, could not be read. Discarding the whole rating hides such controls.

For counts that follow the Security posture page, `descriptive` entries belong in neither the passed number nor the total. A second kind stays out too: entries with `status` `attestation_not_enabled`, which nobody can attest to. The API rates them `not_attested`, while the page shows them as Descriptive and does not count them.